"Google Cloud setup steps for platforms" names the procedure for a business that passes Enterprise Frontier Safeguards (EFS) on to customers of its own. Such a business follows those steps in place of the regular setup for EFS on Google Cloud's Agent Platform. EFS is a beta feature in which Cloud Storage buckets in a Google Cloud project hold encrypted copies of the prompts and responses it covers.